Fallback credit is a beta feature of Claude Platform. When one model refuses a request, a developer can retry that request on a different model, and fallback credit keeps the developer from paying to cache the same conversation a second time. The feature is turned on with a beta header:

```
fallback-credit-2026-07-01
```

The model that serves the retry is called the fallback model.